The MCP server in the CLI chatbot project of Claude Academy's "Claude with Google Cloud's Vertex AI" course exposes exactly two tools to Claude. One tool reads a document's contents, and the other updates a document's contents. An MCP server is the component that provides tools, while the MCP client handles the user and communicates with Claude. The documents these tools act on are kept in memory and include files like `report.txt` and `spec.md`.